Where should the error handling go? A developer on a fleet-maintenance app asked this after wrapping the body of a Python `log_repair` function in `try`/`except` and still seeing a `ValueError` crash the process. The app uses the Anthropic SDK's beta tool runner, `client.beta.messages.tool_runner(...)`, with `stream=True` and tools declared by `@beta_tool(eager_input_streaming=True)`.

The handler inside `log_repair` never fires because the runner never calls a tool function on unparseable input. The exception surfaces earlier, while the per-turn stream is being iterated. The guard therefore belongs around the runner loop:

```python
try:
    for stream in runner:
        for event in stream:
            show(event)  # the app's own display code
except ValueError:
    ...  # start a new runner
```

Recovery requires a new runner, since a consumed one cannot be iterated again. That new runner starts from a message history the app mirrored during iteration.